**How to continue a Claude API conversation with `drop_block` (beta)**

Use this procedure when the Claude API rejects a request with a 400 `invalid_request_error` saying that a thinking block "is bound to a different conversation", and you would prefer not to strip thinking blocks from the history yourself.

1. Add the beta header `thinking-binding-controls-2026-08-01` to the request.
2. Set `thinking.block_binding.prefix_mismatch_behavior` to `"drop_block"`.
3. Check the thinking type. If the model is Claude Sonnet 5.5 or Claude Haiku 5.5, `block_binding` has one working combination, which is `thinking: {"type": "adaptive"}`.
4. Retry the failed request.
5. Keep both the header and the setting on each request that follows in that conversation. They are not a one-time repair.

With adaptive thinking, the `thinking` field looks like this:

```json
{
  "thinking": {
    "type": "adaptive",
    "block_binding": {
      "prefix_mismatch_behavior": "drop_block"
    }
  }
}
```

Skipping step 1 leads to a different failure. A request that includes `thinking.block_binding` but lacks the beta header gets a 400 `invalid_request_error` with this ending:

```text
block_binding: Extra inputs are not permitted
```

For that message, add the header, turn thinking on, or take the field out of the request.

This procedure rescues a conversation whose history has already been edited. Such a conversation won't recover through resending alone, nor through a fix to the editing code while the edit is still part of the history. To keep new conversations from hitting the error, make your history handling append-only.